**Where do I get the client ID and secret for Claude Desktop's Google connector?**

You create them in your own Google Cloud project. For Claude Desktop on third-party inference, Google's remote MCP servers are reached with an OAuth client that you make in the Google Cloud Console, after the project has an OAuth consent screen:

1. Open **APIs & Services → Credentials**.
2. Choose **Create credentials → OAuth client ID**.
3. Set the application type to **Desktop app**.
4. Copy both values when Google displays the new client.

You can tell the two apart by shape. The **Client ID** ends in `.apps.googleusercontent.com`, while the **Client secret** starts with `GOCSPX-`. Both go into the server's entry in the Enterprise Admin Console.